**Is a 500-token thinking budget OK on an older Claude model?**

*Legacy service, older Claude model, TypeScript. I'd like `budget_tokens: 500` for quick tasks, and `budget_tokens` equal to `max_tokens` for hard ones.*

Neither value is valid. Older Claude models enable extended thinking in the Claude API with `thinking: {type: "enabled", budget_tokens: N}`, and N has two constraints: it must be at least 1024, and it must be less than `max_tokens`. A budget of 500 is under the minimum, and a budget equal to `max_tokens` is not less than it.

```typescript
const response = await client.messages.create({
  model: MODEL_ID, // an older model
  max_tokens: 16000,
  thinking: { type: "enabled", budget_tokens: 1024 },
  messages: [{ role: "user", content: "What is 27 * 453?" }],
});
```

Revisit this when upgrading: Fable / Mythos 5/5.1/5.2, Opus 4.7+, Sonnet 5+ and Haiku 5.5 return a 400 for `budget_tokens`.